Sofia, an architect, wants Claude to send her a long write-up and a dozen drawings over Discord, as an answer to one particular message.

The `reply` tool of the Discord plugin for Claude Code sends to a channel. It takes `chat_id` and `text`, plus two optional parameters. `reply_to` is a message ID and gives native threading, which ties the answer to Sofia's message. `files` takes absolute paths for attachments, with a maximum of 10 files at 25MB each. Twelve drawings therefore exceed what one `reply` call accepts.

The long text is less of a problem, because `reply` auto-chunks, splitting it into pieces. Any files attach to the first chunk. The tool returns the ID or IDs of the messages that it sent.